What turns AI from a tool into a thinking partner, in the AI Fluency Framework, is an ongoing cycle of communicating with the AI and critically evaluating the interaction. The communication side is the competency named Description, and the evaluation side is the one named Discernment. Claude Academy's AI Fluency for Students course describes the pair as a continuous loop of feedback and improvement within the 4D Framework.